Three builds of a birdwatching identification app are on the roadmap: a rough one for the developer's own testing, a public one with no server, and a later edition that goes through the club's existing back end. Claude for Foundation Models, the beta Swift package for the iOS, macOS, visionOS and watchOS 27 betas, covers each case through the `auth:` argument of `ClaudeLanguageModel`.

```swift
// Development only
ClaudeLanguageModel(name: .sonnet5, auth: .apiKey("YOUR_API_KEY"))

// Release with no back end
ClaudeLanguageModel(name: .sonnet5, auth: .appAttest(clientID: "clid_..."))

// Release through your own back end
ClaudeLanguageModel(
  name: .sonnet5,
  auth: .proxied(headers: ["X-App-Token": "..."]),
  baseURL: URL(string: "https://api.example.com/claude")!
)
```

The first form must never reach users, because anyone can extract a key from a shipped app and make requests billed to the developer's account. With `.appAttest`, Apple's App Attest service proves that the installation is genuine. With `.proxied`, the relay at `baseURL` adds the Claude API credential on the server.